**Q: I'm new to managing Anthropic resources with Terraform. I have a vault with several credentials in it, and I'd like my configuration to see all of them. Is there something for that, and what do I have to pass in?**

Yes. The Anthropic Terraform provider, installed from the source address `anthropics/anthropic`, has a data source called `anthropic_beta_vault_credentials` that lists the credentials belonging to a vault. It requires exactly one argument, `vault_id`, a String that identifies the vault whose credentials you want listed:

```hcl
data "anthropic_beta_vault_credentials" "example" {
  vault_id = var.vault_id
}
```

Every other argument (`betas`, `include_archived`, `max_items`) is optional. The provider is in public beta, so breaking changes may require updates to your configuration.